# Post-incident review: a shipping key appeared in an agent's sandbox

**Setting.** This example team runs a logistics agent on Claude Managed Agents (beta, header `managed-agents-2026-04-01`) in a cloud environment. The agent's code calls a carrier API with a key stored in a vault as an environment variable credential, a credential type that self-hosted sandboxes do not offer.

**What happened.** An engineer found the real key in a response that the sandbox had received. The team had expected this to be impossible, because sandbox code holds only a placeholder. Managed Agents substitutes the real value in outgoing HTTPS requests, and only in requests to hosts the credential allows.

**Cause.** The credential allowed a wildcard that covered the carrier's debugging host, which echoes request headers. The substitution worked as designed, and the host then returned the key. Responses are not redacted on their way into the sandbox.

**Second finding.** The credential had been created without `injection_location`, so both header and body injection were enabled. Bodies are riskier because they are often assembled from content the agent has read.

**Actions.**

1. Keep the credential's `networking` at `limited` and replace the wildcard with the exact API host. Shared-hosting domains and header-echoing hosts stay off the list. Switching to `unrestricted` was rejected, since the secret would then be inserted into requests to any host the environment lets the sandbox reach.
2. Confirm that the environment allows the API host too, because the credential's list does not open it.
3. Verify that the carrier reads its key from a header, then send both fields, since an update alters only the fields it contains:

```json
{"header": true, "body": false}
```

**Remaining exposure.** Sandbox code can still use the key against every host the credential allows. Had the carrier expected the key in the body, it would have received the placeholder and rejected the request.